**Q: I see our Claude Tag self-hosted Agent Proxy contacting Anthropic about twice a minute. Is that telemetry? What else does it call on its own?**

That matches the heartbeat, which the proxy sends about every 30 seconds with details such as a random ID and its version. The self-hosted Agent Proxy (public beta) carries outbound traffic for sessions in a self-hosted environment, and it makes three other kinds of calls to the Anthropic API for itself:

- It gets short-lived tokens with its Agent Proxy key.
- It gets Anthropic API tokens for runners and sessions.
- It fetches the certificate authority (CA) certificate for the GitHub relay, which passes GitHub requests to Anthropic.

The running proxy sends no telemetry and calls no other Anthropic address for itself.